**Q: Odd one: my Claude Managed Agents coordinator delegated a task to an agent that I never put in its roster. Is that a bug? What model was that agent even running?**

That is the default behavior of the beta `multiagent_20261001` type (Amazon Bedrock accepts only the `coordinator` type). The setting `subagents.inline_agents` is on by default, and it lets the coordinator delegate to agents that it defines itself, in addition to those listed in `subagents.predefined_agents`. An inline agent runs on the coordinator's model and has all of the coordinator's tools. A coordinator created with `claude-opus-5-6`, for example, gets inline agents on `claude-opus-5-6`.

If you want delegation limited to your list, add `"inline_agents": {"type": "disabled"}` inside `subagents`.